The ceiling in the openshell-policy quickstart (anthropics/claude-quickstarts) binds agentpolicy, not the NVIDIA OpenShell gateway. A rule a person approves there (`openshell rule approve`) or writes there (`openshell policy update`) is live at once, with no proof. An approved proposal is recorded as a grant; a policy update is not recorded at all. Either is checked only at the session's next work item: a sandbox outside the ceiling is replaced, and one the prover cannot decide gets no worker until a person removes the rule or deletes the sandbox. Approve only what the ledger shows proved inside (`recommend_approve`), and reject the rest with a reason the agent can act on.